**Two outputs from one pass: live text and a final message in the Anthropic Java SDK**

Streaming from the Claude Messages API serves two needs that arrive at different times. A user wants to see text while it is being produced, and the program wants a complete record afterwards. The Anthropic Java SDK meets both in a single pass over the events, where `params` is the request's `MessageCreateParams`:

```java
MessageAccumulator accumulator = MessageAccumulator.create();
try (StreamResponse<RawMessageStreamEvent> streamResponse = client.messages().createStreaming(params)) {
    streamResponse.stream()
        .peek(accumulator::accumulate)
        .flatMap(event -> event.contentBlockDelta().stream())
        .flatMap(deltaEvent -> deltaEvent.delta().text().stream())
        .forEach(textDelta -> System.out.print(textDelta.text()));
}
Message message = accumulator.message();
```

The live output is the narrowing path. It starts from `streamResponse.stream()`, a sequence of `RawMessageStreamEvent` objects. `event.contentBlockDelta().stream()` reduces these to delta events, meaning increments of a content block, and `deltaEvent.delta().text().stream()` reduces those to text deltas, which the `forEach` prints.

The final output is the accumulating path. Because `peek` comes ahead of both `flatMap` steps, the `MessageAccumulator` receives the events before they are narrowed. From them it builds a `Message` that holds the content, any tool calls, the stop reason and the usage. A program that needs one of these values takes it from that `Message` and does not reconstruct it by concatenating deltas.

The order of the statements follows from the timing. The accumulator is created ahead of the try-with-resources block that owns the `StreamResponse`, so it is available both while events flow and after the block closes. The call to `accumulator.message()` comes last because it throws unless the stream was read to its end.